The lead developer of a university's student-services bot suspects that its many specialist agents could be simplified, but he is wary of experimenting on a system that students use during enrolment week. He would like to rehearse somewhere safe first.

Anthropic's subagent migration kit, described in its October 22, 2026 article on folding subagents, is built for this. A subagent is an agent with its own context window, tools and instructions, orchestrated by a coordinator. The kit chains four Claude API skills (`/claude-api build-eval`, `/claude-api prompt-audit`, `/claude-api hillclimb` and `/claude-api cost-optimize`) into one guided workflow for assessing a multi-agent system and moving it to a single agent loop. It also includes a demo that can be tried on a mock system. The developer can work through the demo first and run the kit on his real agent afterwards.